**`onFailure` and command hooks in Claude Code: start errors and exit codes**

The `onFailure` field of a Claude Code hook (v2.1.295 or later) controls whether an action is blocked when the hook fails. A command hook fails if it can't start, for example because its script or executable doesn't exist. It also fails if it exits with any code other than 0 or 2. That second rule holds even when the hook printed JSON allowing the action, such as `permissionDecision: "allow"`. A hook that wants its JSON decision to count must exit 0.